The Constant Contact app for Claude includes three email campaign tools whose names end in POST, PATCH and PUT:

```
createEmailCampaignUsingPOST
renameEmailCampaignUsingPATCH
updateEmailCampaignActivityUsingPUT
```

They are the last three of the 14 tools on the app's Claude marketplace listing. Their names refer to creating a campaign, renaming a campaign and updating a campaign activity.